`text_to_speech.stream` on the ElevenLabs Python client delivers synthesized speech as a sequence of audio chunks. The Claude Cookbook notebook "Low latency voice assistant with ElevenLabs" uses it with the `eleven_turbo_v2_5` model to shorten the silence before Claude's reply is heard. `claude_full_response` is the complete reply text and `VOICE_ID` is the selected ElevenLabs voice.

```python
audio_buffer = io.BytesIO()
audio_generator = elevenlabs_client.text_to_speech.stream(
    voice_id=VOICE_ID,
    output_format="mp3_44100_128",
    text=claude_full_response,
    model_id="eleven_turbo_v2_5",
)
for chunk in audio_generator:
    audio_buffer.write(chunk)
```

The first chunk arrived after 0.39 seconds in the sample run.